The three `anthropic-ratelimit-requests-*` headers, ending in `limit`, `remaining`, and `reset`, appear on a Claude Tag API response once the request has been checked against its read or change budget, regardless of status. They are absent when the request is refused earlier. That happens when the key, scope, or headers are wrong, when the organization doesn't have the API and every request returns `404`, or when an access error results because the organization isn't enabled for changes or has a restricted compliance configuration. The API is in beta for Claude Enterprise organizations only.